**Field guide to the response of a Word document request**

Suppose a Python SDK call to the Claude Messages API asks `claude-opus-5-6` to "Write a 2-page report on the benefits of renewable energy". The call enables the code execution tool and offers the Word Agent Skill, Anthropic's pre-built Skill for creating and editing documents:

```python
container={"skills": [{"type": "anthropic", "skill_id": "docx", "version": "latest"}]},
tools=[{"type": "code_execution_20260521", "name": "code_execution"}],
```

The report itself stays in the code execution container as a saved file. What comes back in the response is a reference to it, holding a file ID that the Files API accepts for download. Reaching that ID means descending through three nested layers.

| Where you are | Type at that layer |
|---|---|
| A block in `response.content` | `bash_code_execution_tool_result` |
| `block.content` | `bash_code_execution_result` |
| An item in `block.content.content` | `bash_code_execution_output` |

All three names begin with `bash_`, and the reason is that the code execution tool runs a Skill's code by way of its Bash sub-tool. These are the result types returned by current versions of the tool.

In Python, test the type at the two outer layers, then read `file_id` from the items at the innermost one:

```python
file_id = None
for block in response.content:
    if block.type == "bash_code_execution_tool_result":
        if block.content.type == "bash_code_execution_result":
            for output in block.content.content:
                file_id = output.file_id
```

If no block matches, `file_id` remains `None`, so check it before passing it to the Files API.